**Offering shared SSH connections in Code**

An administrator who wanted every person to see the same SSH connections in the environment menu of Claude Desktop's Code could supply them through configuration starting on 2026-11-05, in third-party deployments. The check against `sshHostAllowlist` continued to apply to all of these connections. Version 4.23118.0 delivered this as `sshConfigs`, which was released in beta.